Some tool calls in Claude Managed Agents can't finish until your application supplies a confirmation or a result. If a session lets the agent carry on while its calls run, the time to answer such a call is when its event reaches your client. Check for this behavior, and change the client if needed, when you reuse an existing client for sessions that have the async tools beta enabled.